**Q: I've used Terraform for years, and `prevent_destroy` is my safety net. If a repo cleanup drops the EFS bucket's setup file, the bucket is still protected, right?**

A: No. For Enterprise Frontier Safeguards (EFS, in beta) customer-owned storage on Google Cloud, that protection depends on the setup file being there. The setup file is the Terraform file that you get from the Claude Console and apply in your cloud account. Without it, Terraform plans to destroy everything still in the state, and `prevent_destroy` no longer stops it.

Keep the file together with its Terraform state, including while you stop using the bucket. The last step of leaving is a targeted `terraform destroy` whose plan must add and change nothing and destroy only `google_storage_bucket_iam_member` resources, which are Anthropic's grants.